A bookkeeper at an advertising agency closes the books monthly and has been deleting the daily and weekly lines from the Claude spending report by hand. The report comes from List Effective Spend Limits, the beta Claude API endpoint for Claude Enterprise organizations (it does not support Claude Console organizations), and it can do that filtering itself. The optional `period[]` query parameter limits the output to the periods named: `"daily"`, `"weekly"` or `"monthly"`, with up to 3 items. Without it, the endpoint returns a row for every period in which each member resolves a spend limit, which is where the extra lines came from.

```bash
curl -G https://api.anthropic.com/v1/organizations/spend_limits/effective \
    -d 'period[]=monthly' \
    -H 'anthropic-version: 2026-10-21' \
    -H "Authorization: Bearer $ANTHROPIC_API_KEY"
```